# How the project conversation routes your messages

Projects in Claude Code (public beta on Pro, Max, Ultra, Team, and Enterprise plans) divide labor between a conversation and its threads. The project conversation is where you give Claude work. It accepts a single task, several tasks together, updates, and loose thoughts as they occur to you. Threads, which are cloud sessions unless you let Claude run them on your computer, carry out the work and report back.

Claude chooses a destination for each message. A quick question is usually answered right in the conversation. New work is assigned either to a fresh thread or to a thread already active in that area, and Claude says which it chose. A message holding several unrelated tasks is split into separate threads.

Not every task starts immediately. Claude sometimes offers a **Suggested threads** list instead. Each suggestion has an arrow that starts that thread, and when the list has several entries, a button beneath it launches them all.

The routing can be corrected in ordinary language. If Claude opened a thread for something you wanted answered on the spot, tell it to answer in place. If a follow-up went to a new thread, ask Claude to reuse the existing one for follow-ups.

Results are read in the thread rather than in the conversation. Every new thread appears in the conversation, and clicking it opens the thread, which is where its full results are kept. Any files the thread produced can also be found in the project's **Context** tab.